**Recording, live stream and live transcription helpers**

`getRecordingHelper()`, `getLiveStreamHelper()` and `getLiveTranscriptionHelper()` return three feature helpers of the Zoom Video SDK for Linux, each with its own start method. The recording helper begins a cloud recording with `startCloudRecording()`. The live stream helper begins a stream with `startLiveStream()`, and the live transcription helper begins speech-to-text with `startLiveTranscription()`.

```cpp
sdk->getRecordingHelper()->startCloudRecording();
sdk->getLiveStreamHelper()->startLiveStream("rtmp://...", "stream-key", "broadcast-url");
sdk->getLiveTranscriptionHelper()->startLiveTranscription();
```